The head of legal at an engineering firm has a simple rule: suppliers never get to train on anything of the firm's. She would like to say so once and have it written down as a single line.

The cold-start-interview skill of the commercial-legal plugin, in Anthropic's claude-for-legal repository, accepts the stance but not the single line. It records positions per dimension in a `## AI/ML training rights` section of the practice profile, the file the interview writes to describe the team's practice. In the skill's words, "Hard no across the board" is a valid answer, "but it's seven hard nos, written explicitly, not one."

The plugin's review skill runs a seven-point sub-checklist on this clause and each point needs its own position, so her profile states her refusal on each, from explicit training grants through to downstream regulatory chain.